**Brevity rules that outlived their use**

An outdated style rule is a system prompt instruction about writing, such as telling the model to drop grammar for brevity, that can get in the way on Claude Opus 5.6. If the model's writing is hard to follow, remove rules of this kind. Anthropic's testing found more natural and more readable writing without them. Make the edit in new conversations only, because changing a system prompt mid-conversation can fail the prefix check and return a 400 error.